If you declared the wrong purpose while linking an AWS account or a Google Cloud project in Anthropic's Verification Portal, the correction isn't one that you make alone. For example, you might have picked **Internal use** for an account that actually runs a product for outside users, which counts as **Customer use**. Switching between those two answers afterward goes through Anthropic support.